**Q: I just cloned Anthropic's anthropics/commerce-agents repo and I'm a bit lost. What is `shopping-agent/core` for, and where does the code that actually runs a conversation live?**

`shopping-agent/core` is the Python package `shopping_agent`, and it holds everything that the shopping agent's three runtime paths agree on. The shopping agent is the customer-facing agent that a business embeds in its app. It is defined once and runs on the Messages API, the Claude Agent SDK and Managed Agents.

The turn loops are kept outside the core package, in the sibling directories `runtime-messages-api/` and `runtime-agent-sdk/`. The server for the hosted path is in a third sibling, `managed-agents/`. Shared pieces such as the types, the prompt, the tool contracts and the gates stay in core.